Consider a chat history that opens with an `assistant` greeting and later contains back-to-back `assistant` messages. Before October 8, 2024, each of those traits broke a rule of the Claude Messages API. The update on that date accepted a first message that was not from `user`, and it merged consecutive `user` or `assistant` messages into one message instead of returning an error. The change was announced as loosened restrictions on the ordering of turns.